The Zoom Rivet lifecycle pattern, set out in the `rivet-sdk` skill of the partner-built Zoom plugin for Claude, opens with two setup steps. Step one is choosing modules and an auth model for each module, from Client Credentials, User OAuth, S2S OAuth and Video SDK JWT. Step two is instantiating the client or clients with credentials, a webhook secret and a per-module port. Rivet is a Node.js framework for server-side Zoom integrations.